**How does the siege skill in math-proof keep track of what a stalled proof still lacks?**

From round ESC_ROUND on, unless a complete proof or refutation is in hand, the judge of `/math-proof:siege` keeps a summary section headed 'The chain and the missing statement' and rewrites it every round. Its four parts are Chain, Missing statement, Why it should hold, and Tried so far. The Chain derives the goal, or its negation for a disproof, step by step from PROVED results cited by ledger number plus exactly one statement not yet proved. When the material does not yet reduce the goal to a single statement, the judge takes the strongest intermediate claim the main line needs next and says what would remain after it.